**Changing who an organization-owned Plugin is for**

Two scopes are available when adjusting which members an organization-owned Plugin on the Claude platform is for: the entire organization, or a single RBAC Group. Sending POST to `/v1/organizations/plugins/{plugin_id}/installation_settings/{target}` creates or changes the setting at that scope, and sending DELETE to the same path takes away the Plugin's own setting there. The beta organization Plugins API names these calls Set Plugin Installation Setting and Remove Plugin Installation Setting.